The Conquest MCP Server, once connected, gives a Claude user three abilities that its marketplace listing spells out. The user can pull up a client's plan, check how far the client has progressed toward their goals, and explore strategies from Strategic Advice Manager® (SAM), Conquest's AI expert system. According to the listing, all three can be done without context switching.